**Our shop runs software that isn't Fusion, Infor or NetSuite. I assume that means Claude for Manufacturing can't use any of its data. Right?**

That assumption is mistaken. The Claude for Manufacturing plugin ships with connectors for Autodesk Fusion, Infor, Microsoft 365 and Oracle NetSuite, and Anthropic gives a route for systems that have no connector. You save regular exports from that system to Microsoft 365, and Claude works from those files. Because Claude reads the exported files instead of connecting to the system itself, the exports are meant to be saved regularly. Microsoft 365 therefore plays two roles: it is one of the four connectors, and it is the place where exports from unconnected systems are stored.